# Decision guide: does this work need a Claude Cowork project, and how should it start?

Claude Cowork offers two places for standing context. Global instructions, the brief that applies to all sessions, are about you. A project is about the work: it is a workspace tied to one particular stream, such as a customer, a recurring deliverable or a launch.

## Question 1: Is this an ongoing stream of work?

Three kinds of work suit a project well.

| Kind of work | What happens inside the project |
|---|---|
| A client or account | Meeting prep, follow-ups and review drafts all take place there, and Claude picks up the relationship as it goes. |
| A recurring deliverable, such as a monthly report, quarterly review or weekly leadership update | Every cycle is a new conversation in the same project and builds on the insights of the previous one. |
| A launch or initiative, such as a redesign, migration or program rollout | Briefs, decisions and status updates stay in one place until the work ships. |

Information about your own role or your preferred tone belongs in global instructions instead.

## Question 2: Where do the materials live today?

The answer points to one of three ways to create the project.

- **Nothing has been gathered yet.** Start from scratch. The project begins empty, and you add instructions and context along the way.
- **The files sit in a folder on your computer.** Start from that existing folder, which becomes the project's working directory.
- **You have already built up a project in your conversations with Claude.** Start from that existing project, so that its instructions and knowledge carry over.